**Question:** A colleague told me the Valuecase App only lets Claude look at what's in our onboarding spaces and can't change any of the content. Is she right?

**Answer:** She's mistaken. The Valuecase App, which connects Claude to a Valuecase workspace through Valuecase MCP, lists several content-editing tools on the Claude marketplace:

```
add_or_edit_content_items
edit_content_item
delete_content_items
insert_asset_library_item
get_content_editing_guide
```

Judging by the names, the first three add, edit, and delete content items. `insert_asset_library_item` inserts an item from an asset library, and `get_content_editing_guide` fetches a guide to editing content. Note the two similar names: `add_or_edit_content_items` is plural, while `edit_content_item` is singular.